A data engineer reaches Claude through a third-party provider and has never chosen how Claude Code should handle permissions. After an update, he notices that his interactive sessions open in a different mode than before, and he wants to pick the starting mode himself.

Claude Code 2.1.283 (September 25, 2026) changed interactive sessions on third-party providers, or with telemetry off, to start in auto mode when no permission mode is configured. He had configured none, so the new default applied to him. The `permissions.defaultMode` setting still overrode this default, so he sets it to the permission mode he prefers.

The default later widened. Version 2.1.284 (September 28, 2026) made interactive terminal and VS Code sessions start in auto mode on every plan and provider when no mode is configured, again with `permissions.defaultMode` as the override.